**So here's something odd: with Claude Opus 5.6, some tool results get a thinking block afterward and others get none. Is my loop broken?**

Uneven thinking of that kind is expected. Thinking between tool calls, called interleaved thinking, is part of adaptive thinking, and under adaptive thinking Claude determines when a result needs more thought. Claude Opus 5.6 can think after each result, but it often skips that step when the next call is obvious.

If it moves on too quickly for your task, raise effort or add a line such as this to the system prompt:

```text
After each tool result, reflect on what it shows and plan your next step before you act.
```

On the Messages API, also confirm that `display` is set to `"summarized"` in the `thinking` parameter, so that you can read the thinking blocks that do arrive.